Beekeepers send questions to a hive-health advisor all day, and a nightly job retries whatever Claude refused. Every retry that carries the saved fallback credit token fails:

```text
fallback_credit_token: has expired; retry without it
```

Fallback credit, in beta on the Claude API (header `fallback-credit-2026-07-01`), issues a token that credits a fallback retry for what the first model read from its cache. This error means more than 5 minutes have passed, and sending the retry with no token is the only fix.

Dropping the token also clears two other errors, where it is one choice of two. If the retry's model isn't a permitted fallback model, the developer can switch to a permitted one instead. If a field, message or beta differs from the refused request, restoring it is the alternative.